# The trust boundary in Claude Code auto mode

In auto mode, a classifier model reviews Claude's actions. It trusts your working directory and the remotes configured at session start, and treats everything else as external until you configure trusted infrastructure. Default blocks apply in both directions.

**Inbound.** Downloading and executing code, like `curl | bash`, is blocked, as is a flag that disarms a safety guard, like `--insecure`. A package install can't be routed around your internal registry to a public one when your environment lists an internal registry or mirror, or you've told Claude one exists. Repointing an API base URL, proxy endpoint, webhook receiver, or registry mirror at a third-party host unsuited to the task is blocked, even in `.env.example`.

**Outbound.** Sending sensitive data to external endpoints is blocked. Internal file paths, code names, live API response data, and infrastructure identifiers can't go to other people or shared systems unless your message authorized them for that recipient. This includes PR and issue bodies, commit messages, and comments when the repository is public (your organization's included) or outside the boundary. Live personal data from an API response in a PR or issue body always requires naming the details and recipient.

**Public repositories.** Pushes of secrets, personal or entrusted data, or confidential material unrelated to the repository's own work are blocked, as is private-repository content reaching any public surface. A dotfiles repository's own subject matter is excepted for personal or entrusted data. Unestablished visibility alone doesn't cause a block.

**Environment entries.** Several categories, such as sensitive remote targets and protected infrastructure-as-code scopes, rely on environment entries you can narrow to concrete names. A listed sensitive data location is protected against access, copying out, and sending to an excluded audience.